**Added a task timeout to our Claude pipeline and p50 didn't budge. Is it doing anything?**

An unchanged median is expected. A timeout is a stop, a limit enforced from outside the model, like `max_tokens` or a cap on calls per task. A stop belongs above what healthy Claude API tasks need, and at that level most tasks finish without reaching it. It therefore rarely moves p50 or p90, the times within which 50 and 90 percent of tasks finish. Judge it on the worst case: look at how long your slowest tasks now run. To shorten the typical task, look at levers such as effort or model selection.